**Q: I found a file called RUNBOOK.md under the scribe skill in the Zoom plugin for Claude. What is it for, and when should I open it?**

That file is the Scribe 5-Minute Preflight Runbook. It belongs to the `scribe` skill of the partner-built Zoom plugin for Claude, in the GitHub repository anthropics/knowledge-work-plugins. Its opening instruction is "Use this before deep debugging," so you run through it first when a Zoom Scribe transcription integration misbehaves. The checklist asks you to confirm the right product, the credentials, the mode selection, the storage and webhook inputs, and the post-processing contract. It then lists quick probes to run and gives a fast decision tree that maps symptoms, such as a `401` or a `413`, to likely causes.